# Design review: Diligence in a follow-up email workflow

**Proposal under review.** A home cleaning business wants AI to write personalized follow-up emails to new leads and send them with no one reading them first.

**Basis for the review.** The comments draw on "Tying it all together", a lesson in Claude Academy's AI Fluency for Small Businesses course. The lesson's video runs 10 minutes and combines the four dimensions of the 4D Framework, which are Delegation, Description, Discernment and Diligence, to build a repeatable AI-augmented workflow for common small business tasks.

**Comment 1: the task is in the wrong category.** The course lists drafting personalized follow-up emails, along with summarizing customer feedback, under "AI can assist, human decides". In that category AI may draft, prepare or organize, but a person reviews the result before anything is sent. The proposal should add that review step.

**Comment 2: the proposal has no Diligence plan.** When a business process is automated, the course expects planning for three kinds of Diligence, named Creation, Deployment and Transparency Diligence. The proposal does not mention any of them.

**Comment 3: customer-facing practices are missing.** For an automation that customers deal with, the course describes Diligence as three habits, and the revised design should include each one:

- Someone reviews outputs before they reach customers.
- The business is honest about AI's role.
- Customers have a clear path to a human.

**Recommendation.** Keep AI as the drafter, have the owner read and approve each email, and resubmit the design with a Diligence plan attached.